A workspace ID and a service account ID together identify the membership record to fetch. In the Claude API, both values travel as strings in the URL path, the first as `workspace_id` and the second as `service_account_id`. A request may add the `anthropic-version` string header, though it is optional. These inputs belong to the Get Service Account Workspace Member endpoint, which is authorized by an `org:admin` OAuth access token and rejects Admin API keys.